**No refresh tokens for self-hosted agents**

Refresh tokens have no place in the exchange between an authorization server and a self-hosted Claude Managed Agents deployment. The administrator configures the server to hand out only bearer tokens with a short lifetime when it accepts a workload authorization grant. No other server should accept such a token, so its audience is one accepted solely by the MCP server that the grant request identifies in `resource`.